Staring at the top of her Python file, Noor wonders which lines survive once her greenhouse-monitoring assistant stops running its own agent loop. The file currently starts with Claude Agent SDK imports:

```python
from claude_agent_sdk import (
    ClaudeAgentOptions,
    ClaudeSDKClient,
    create_sdk_mcp_server,
    tool,
)
```

For Claude Managed Agents (beta), all four names go away. The Managed Agents version imports the `anthropic` package and builds an API client:

```python
from anthropic import Anthropic

client = Anthropic()
```

Three namespaces on that client do the work. `client.beta.agents` holds the agent definition, meaning the model, system prompt and tools. `client.beta.environments` defines the environment that sessions use, including its networking. `client.beta.sessions` creates sessions and, through `client.beta.sessions.events`, sends and streams their events. Noor's greenhouse lookup function remains ordinary Python in her process, without the `@tool` decorator.